**Incident review: two forgotten jobs calling older Opus models**

*Summary.* A team found in late August 2026 that two scheduled jobs on the Claude API had been failing. Each depended on something that the platform had withdrawn.

*Job one: the autocomplete refresh.* It called `claude-opus-4-7` with `speed: "fast"`. Fast mode for Claude Opus 4.7 was removed on July 24, 2026. The author had assumed that the request would quietly drop to standard speed, as it does on Claude Opus 4.6. Claude Opus 4.7 does not fall back and returns an error. Two fixes were open: remove `speed: "fast"` and stay on Claude Opus 4.7, which remained available at standard speed, or keep fast mode by moving to Claude Opus 5 or Claude Opus 4.8.

*Job two: the weekly digest.* It was pinned to `claude-opus-4-1-20250805`. Claude Opus 4.1 was retired on August 5, 2026, after which all Claude API requests to it failed. No parameter change could help, so the job moved to Claude Opus 5, the recommended upgrade. The External Researcher Access Program, through which researchers can request ongoing access, did not fit a production digest.

*Why ownership was unclear.* Nobody knew which workspace the jobs' keys belonged to.

*Follow-up actions.*

1. Log the `anthropic-workspace-id` response header, available since August 11, 2026. It holds the `wrkspc_`-prefixed ID of the workspace that the API key or access token resolved to, even when that is the default workspace.
2. Try each rewritten request in playground, the Claude Console tool that replaced Workbench on August 18, 2026. It supports every Messages API parameter and shows the full SDK request and the API response for a run.